**New here. Our admin hooked up the company GitHub Enterprise Server to Claude Code. How do I tell a cloud session to use our server instead of github.com?**

You don't have to tell it. Claude Code reads the git remote in your working directory, detects the GitHub Enterprise Server (GHES) hostname from it, and routes the session through the instance your organization configured.

Clone the repository, replacing the hostname and path with your own, then start the session from inside it:

```bash
git clone git@github.example.com:platform/api-service.git
cd api-service
claude --cloud "Add retry logic to the payment webhook handler"
```

The quoted text is the task for the session. This works on Team and Enterprise plans once an Owner has connected the GHES instance.